**Can I tell whether a Managed Agents thread was started by a workflow run?**

Yes, check `workflow_run_id` on the session thread object in the Claude API's beta Managed Agents sessions. If a workflow run created the thread, the field holds that run's identifier as a string. For any other thread it is `null`. The field appears in the `BetaManagedAgentsSessionThread` object returned by `POST /v1/sessions/{session_id}/threads/{thread_id}/archive`, for example:

```json
{
  "id": "sthr_011CZkZVWa6oJjw1rgXZpnBt",
  "type": "session_thread",
  "workflow_run_id": null
}
```

In this excerpt, no workflow run created the thread. A separate field, `parent_thread_id`, names the thread that spawned it and is null for the primary thread.